**Q: Which risk levels, duties and enforcement details does reg-gap-analysis look for in each AI regime?**

The research framework of the reg-gap-analysis skill (ai-governance-legal plugin, anthropics/claude-for-legal) spells out all three. For risk tiers, Claude is to find how the regime distinguishes prohibited, high-risk, limited-risk and minimal tiers, and what falls in each. For substantive obligations, the skill lists transparency, documentation, human oversight, bias testing, registration, incident reporting and vendor flow-down, meaning obligations passed down to AI vendors or up from them. For enforcement, the research covers which regulator enforces the regime, what penalties apply, and whether there is any private right of action.